The `max_tokens` parameter of a Claude API request covers thinking tokens as a subset; thinking has no allowance outside it. Those tokens, which Claude generates when thinking is enabled, also count toward the context window limit and toward rate limits. Under adaptive thinking, Claude determines its thinking allocation dynamically, so the number of thinking tokens differs from one request to the next.